# Message threads (beta) in the Anthropic Go SDK

A message thread is a beta feature of the Anthropic Go SDK (anthropic-sdk-go) that stores a conversation on the server. Because the server already holds the earlier turns, each request made through the thread carries only the new messages, and the application does not resend the whole history. A thread is created with `client.Beta.Messages.NewThread(...)`, and each turn goes out through `thread.Send`.